**Fetching web pages in Manual mode**

*Scheduled task in Claude, approval mode is Manual. Can it open any URL it wants?*

It can't. In Manual, a run of a Claude scheduled task can fetch a web page only when the page's address has one of three origins: it's written in the task's instructions, it came from a search, or it came from an earlier fetch. If you have a recurring research task that must read a particular competitor's page, put that page's address directly in the instructions so the run is allowed to fetch it. On the legacy layout, where the message box shows **Chat** and **Cowork**, Manual is labeled **Manually approve**.